`allow_mcp_servers` is a networking setting of a `limited` Claude Managed Agents (beta) environment, named `allowMcpServers` in Java, `allowMCPServers` in PHP, `AllowMcpServers` in C#, and `AllowMCPServers` in Go. It is off by default. It opens no host to sandbox code, because Managed Agents connects to MCP servers from Anthropic's servers. Leave it off and put the host of each MCP server you operate or trust in `allowed_hosts`. Every host listed there is also open to code in the sandbox.